After switching her test runner to the container-based sandbox on Windows, Amara finds that the call she used to wrap commands now throws.

This is expected under the experimental MXC backend (`windows.backend: 'mxc'`) of the Anthropic Sandbox Runtime (srt). Here the MXC SDK starts the process itself, so `wrapWithSandboxArgv()` throws, and commands start with `SandboxManager.spawnSandboxed()` instead:

```typescript
const proc = await SandboxManager.spawnSandboxed('npm test', { cwd })
proc.stdout?.pipe(process.stdout)
proc.stderr?.pipe(process.stderr)
const { exitCode, timedOut } = await proc.wait()
proc.dispose()
```

The code forwards the command's output and errors, waits for the result with `wait()`, which yields `exitCode` and `timedOut`, and finishes with `dispose()`. If Amara needs to stop a run early, `kill()` ends the command and everything it started.